Public availability of the JWKS (JSON Web Key Set) endpoint determines one setting when an AWS account is registered as a token issuer for the Claude API. The account's STS issuer URL exposes such an endpoint, so the federation issuer created for Workload Identity Federation (WIF) needs only a name, that URL, and a one-key `jwks` object:

```json
{"name": "aws-sts", "issuer_url": "https://<uuid>.tokens.sts.global.api.aws", "jwks": {"type": "discovery"}}
```

The setting written as `"jwks": {"type": "discovery"}` is called discovery mode.